A code-migration tool shows customers a progress panel while an agent converts their repository. One large job went quiet partway through, and the developer needs the panel to tell the difference between running out of allowed spend and stopping for some other reason.

The job runs as a session in Claude Managed Agents (beta), created with a `budget`, the optional object that caps the session's cost at public list rates. When the running total reaches the budget's `max_list_cost`, the session issues no new model requests. It pauses and goes idle, and its stop reason is `budget_reached`.

That stop reason is the signal the panel needs. When an idle session reports `budget_reached`, the developer can display a message saying the spending limit was hit, so the customer doesn't mistake a paused migration for a finished one.